Two partners at a small investment firm disagree about a packaging company. One thinks newcomers could easily take its business; the other thinks a few large players have the field locked up. They want research that addresses the disagreement point by point.

In Anthropic's financial-services GitHub repository, the equity-research plugin's initiating-coverage skill covers this ground in Task 1 (Company Research). The fourth part of Step 5 (Industry Analysis), "Understand industry structure", has Claude assess five things:

- whether the industry is fragmented or consolidated
- barriers to entry
- supplier and buyer power
- the threat of substitutes
- the regulatory environment

The first two items speak directly to the partners' argument about large players and newcomers. The other three add suppliers, buyers, substitute offerings and regulation to the picture.